**Q: Terraform won't let me tear down an `anthropic_federation_issuer` I created for a test. I never turned on any protection, so what's blocking it?**

The protection is on unless you turn it off. In the Anthropic Terraform provider, this resource, which registers an external OIDC identity provider, has an optional boolean `deletion_protection` that defaults to `true`. While it is `true`, Terraform refuses to destroy or replace the issuer, an action that archives it.

Removal takes two steps. First set the argument to `false` and apply that change:

```terraform
resource "anthropic_federation_issuer" "example_federation_issuer" {
  issuer_url          = "https://token.actions.githubusercontent.com"
  name                = "github-actions"
  deletion_protection = false
}
```

After that apply, you can destroy or replace the issuer.